Marcus maintains internal tools for an events venue. Staff reserve rooms by chatting with Claude, and he wants them to choose a room from a list and approve the reservation with a confirmation step, without leaving the conversation.

The skill that fits is `build-mcp-app`, one of three skills in Anthropic's `mcp-server-dev` plugin for building MCP servers. It adds interactive UI widgets, such as forms, pickers and confirm dialogs, which are rendered inline in chat. A picker would cover the room choice, and a confirm dialog would cover the approval.

Marcus does not have to settle on one hosting style to use it, because `build-mcp-app` works on remote servers and also on MCPB bundles, which are local stdio servers packaged with their runtime. The plugin's entry skill, `build-mcp-server`, hands off to `build-mcp-app` when it recommends the MCP app path.